**Filtering batch results by type misses schema mismatches**

A pipeline that processes Claude batch results and trusts the result type can pass along empty or cut-short JSON. When a model later than Claude 5.5 produces structured output that doesn't fit the schema and stops with `schema_enforcement_failed`, the batch doesn't flag it through the type. Only the stop reason exposes the problem, because the result type reads `succeeded`.